An upload succeeded, yet the agent's sandbox has no file. On a self-hosted Claude Managed Agents server, look at how the worker runs. A worker that you started yourself doesn't receive files, and a Kubernetes sandbox receives them only once copying is turned on as well. These limits belong to the Files API and persist after its server setting enables uploads. A related limit affects clients, which can't download what was uploaded.